# Decision guide: `safeguards_storage` or `transcripts_storage`

Update Workspace (`POST /v1/organizations/workspaces/{workspace_id}`) in the Claude API's beta organization API has two storage settings inside `inference_data_privacy`, a parameter that needs the `anthropic-beta` value `efs-2026-10-01`. They use the same words for their options, yet they cover different data.

| | `safeguards_storage` | `transcripts_storage` |
|---|---|---|
| Data covered | What Anthropic's safeguards systems retain for the Workspace | Copies of transcripts and cases (Anthropic's safety findings about those transcripts) |
| `external` | Goes to the External Storage that `external_storage_id` names | Goes to the External Storage that `external_storage_id` names |
| `internal` | Goes to Anthropic's storage or, on a cloud provider's platform, that provider's storage | No more copies are made |

**To direct safeguards data to External Storage,** set `safeguards_storage` to `external`. When an existing Workspace can't make that change, create a new Workspace with that storage.

**To stop receiving transcript and case copies,** set `transcripts_storage` to `internal`. The same word on `safeguards_storage` doesn't stop anything; it selects Anthropic's or the cloud provider's storage as the destination.

**If the organization has zero data retention,** `safeguards_storage` also switches retention. Moving to `external` turns retention on. Setting `none` turns retention off and detaches this field's External Storage. A change to `internal` has to be made in the Console.

**To adjust one setting only,** leave the other out of the request. An omitted member is unchanged, and neither member can be null.